**When to reconfigure an advisor**

The time to switch advisor models or stop offering an advisor is the start of a new Claude API conversation. In a conversation already under way, such an edit to `tools` leaves earlier thinking blocks invalid, and it can return a 400 where the history-editing check is enforced (for every account on Claude Opus 5.6, Claude Sonnet 5.6, Claude Fable 5.2 and Claude Mythos 5.2). For the same reason, pick the `caching` value of the beta advisor tool (`advisor-tool-2026-03-01`) a single time.